**Edge cases for a lint-fixing bot on Claude Haiku 4.5**

A bot repairs lint failures using Claude Haiku 4.5 as executor, the advisor tool (beta, `advisor-tool-2026-03-01`, which lets the executor consult a stronger model), and Anthropic's alternative Haiku coding prompt. Four boundary situations come up.

**The linter output names the exact fix.** Two instructions apply together. Short reactive tasks, where freshly read tool output determines the next action, need no repeated consults. The Hard rule still demands one advisor call ahead of the task's first `write_file`, `edit_file` or state-changing bash call, in the same turn or earlier. It is a checkpoint that ignores difficulty, so deleting one unused import qualifies.

**The bot wants to look around first.** Running `grep`, `find`, `ls` or `cat` before consulting is allowed, since these read-only commands change no state. Anthropic inserted that exemption after measuring results. The reported gains, about 7.5 percentage points for Haiku on coding and about 7 to 10 for Opus executors on under-calling tasks with the Opus checkpoint block, therefore come from close variants of the published wording.

**A small fix grows into a long one.** Once a task runs past a few steps, the prompt expects a minimum of two calls: one before committing to an approach and one before declaring completion. The same error returning, an approach that will not converge, results that don't fit, or a possible change of approach each warrants a call as well.

**Developers start asking the bot to research rules and libraries.** If lookup or retrieval becomes a substantial share of traffic, the prompt choice needs revisiting. Either use the standard suggested timing and advice blocks throughout, or apply the Haiku block only when a workload-type signal the application already computes marks the request as coding.